**What does the policy-monitor skill in claude-for-legal actually do?**

It keeps a company's AI policy in step with what the company really does. The policy-monitor skill belongs to the ai-governance-legal plugin in Anthropic's claude-for-legal GitHub repository, and it works in two ways. One is a weekly sweep of saved work: AI impact assessments (AIAs), use case triage results and vendor reviews. The sweep looks for policy drift, meaning places where practice has moved and the written policy has not. The other is a direct query, in which someone describes a proposed new AI practice and the skill checks it against the policy. Like everything the plugin produces, the result is a draft for attorney review, not a legal conclusion.